**My check is a judgment call that a shell script can't really make. Can a Claude Code hook have a model decide instead?**

Use a prompt-based hook, configured with `type: "prompt"`. These hooks are meant for decisions that require judgment rather than deterministic rules. Claude Code doesn't run a shell command for them. It sends your prompt and the hook's input data to a Claude model, and that model's only job is to return its decision as JSON containing `"ok": true` or `"ok": false`.

```json
{ "type": "prompt", "prompt": "Check if all tasks are complete. If not, respond with {\"ok\": false, \"reason\": \"what remains to be done\"}." }
```

What `"ok": false` does depends on the event that the hook is attached to. If you need more capability, specify a different model in the hook's `model` field.